**How the Anthropic PHP SDK's platform clients are constructed**

Two construction styles appear among the cloud platform clients of the Anthropic PHP SDK: static constructors, called on the class with `::`, and the ordinary `new` keyword with a named parameter. The SDK has a separate client class for each platform, and the style depends on the class.

*Static constructors.* Three clients are created this way:

- `Anthropic\Vertex\Client` serves Claude Models on Google Cloud (Google managed) and is created with `::fromEnvironment()`.
- `Anthropic\Foundry\Client` serves Microsoft Foundry and is created with `::withCredentials()`.
- `Anthropic\Bedrock\Client` serves Amazon Bedrock (`bedrock-runtime`), for the `InvokeModel` API. It offers a choice between `::fromEnvironment()` and `::withCredentials()`.

*The `new` keyword.* `Anthropic\Bedrock\MantleClient`, the client for Amazon Bedrock (`bedrock-mantle`), takes the AWS region as a named parameter:

```php
use Anthropic\Bedrock\MantleClient;

$client = new MantleClient(awsRegion: $region);
```

The two remaining classes are also built with `new`, and both are in beta. `Anthropic\Aws\Client` is for Claude Platform on AWS, and `Anthropic\GoogleCloud\Client` is for Claude Models on Google Cloud (Anthropic managed). Each accepts a `workspaceId:` parameter.

Five of the six classes share the short name `Client` and differ only in namespace, so the namespace is what identifies the platform. The `Anthropic\Bedrock` namespace holds two of the six classes, and they use different styles: `MantleClient` is built with `new`, while `Client` is built with a static constructor.